URL policies are supplied by the developer; the beta browser toolset in the Anthropic Python and TypeScript SDKs performs URL checks only once one has been written. A URL policy is one of the checks the SDK runs before sending a call such as `navigate` to the driver, the class that operates the browser. Lacking a policy, the SDK inspects no URL at all. Have one ready before pointing a driver at any browser that isn't a throwaway.